Keeping the QuickDesign skill current without rerunning `quickdesign init --skill-only --force` by hand is possible with the QuickDesign Claude Code plugin, where `/plugin marketplace update` brings in each new skill version. The plugin places `SKILL.md` and the `references/`, `pipelines/` and `models/` folders in `~/.claude/plugins/quickdesign/`. Anyone who first installed @quickdesign/cli through npm may keep that copy in `~/.claude/skills/quickdesign/` without conflict, or delete it with `rm -rf ~/.claude/skills/quickdesign` once the plugin is in place.